Security analyst Amara can count how many tool calls Claude Code's auto mode classifier blocks each week, but her manager wants them grouped by reason. She has been reading commands one by one and labeling them in a spreadsheet.

Claude Code can export the label itself. The `classifier_category` attribute on the `claude_code.tool_decision` OpenTelemetry event holds the name of the policy or built-in rule the classifier named when it blocked the call. The name is lowercase with underscores, so the Data Exfiltration rule appears as `"data_exfiltration"`. Amara needs Claude Code v2.1.301 or later and this variable:

```bash
export OTEL_LOG_TOOL_DETAILS=1
```

Two conditions must both hold for the attribute to appear. The event's `classifier_verdict` must be `"block"`, and the classifier must have given exactly one name that Claude Code recognizes as a policy or a built-in rule. Other blocks arrive unlabeled.